**I'm new to Claude Code and just hooked up my AGENTS.md through CLAUDE.md. How do I tell whether it actually loaded?**

Start your next Claude Code session and run:

```text
/context all
```

Look under **Memory files** and confirm that `CLAUDE.md` appears there. `CLAUDE.md` is the name to look for, because it is the file through which Claude gets your shared `AGENTS.md` instructions in this setup.

The check is the same for both ways of sharing the file: a `CLAUDE.md` that contains an `@AGENTS.md` import, or a `CLAUDE.md` symlink created with `ln -s AGENTS.md CLAUDE.md`. Run it in the next session after you make the change.